Yuki's white line-art logo vanishes against pale backgrounds. She named the file "logo-for-dark-mode.png" and hoped that applications connecting to her Model Context Protocol (MCP) server would take the hint.

The MCP 2026-07-28 schema has a dedicated field for this information. An `Icon`, the type for icons shown in a user interface, has an optional `theme` with two possible values. `"light"` indicates an icon designed for use with a light background, and `"dark"` indicates one designed for use with a dark background. The value describes the background, so her white logo is the `"dark"` one:

```json
{
  "src": "https://example.com/logo-white.png",
  "theme": "dark"
}
```

When `theme` is not provided, the client should assume that the icon can be used with any theme, which is wrong for Yuki's artwork, so she sets it.